Applied to a function with type hints and a docstring, `@beta_tool` makes that function a tool for the beta tool runner in the Anthropic Python SDK, the helper that runs tools when Claude calls them. The decorator derives the tool's JSON schema by inspecting the function's arguments and docstring.

```python
from anthropic import Anthropic, beta_tool

@beta_tool
def calculate_sum(a: int, b: int) -> str:
    """Add two numbers together.

    Args:
        a: First number
        b: Second number
    """
    return str(a + b)
```